Authorizing one Azure managed identity to call the Claude API through Workload Identity Federation starts with three values: the identity's object ID, the Microsoft Entra tenant ID, and the client ID of the app registration that represents the Claude API audience. A v2.0 token carries them as `oid`, `tid` and `aud`. In the Anthropic federation rule, the first two go under `match.claims` as `oid` and `tid`. The third, the `<APP_ID>` GUID taken exactly as it appears in a decoded token, goes in the rule's `audience` field.